**A local policy script goes quiet, then runs mid-session**

Kwame's company deploys a script on each Mac that calculates Claude Code rules. After the company began delivering policy from the server, the script stopped running. He plans to withdraw the server policy during working hours and wonders what open sessions will do.

The script is configured through `policyHelper`, the Claude Code managed setting that runs an executable to compute managed settings. When server-managed settings deliver the policy at launch, they take precedence over the helper's source, and the helper doesn't run.

If a later settings fetch reports the server-managed settings removed, Claude Code runs the helper at that point instead of waiting for the next launch. Its output governs the rest of the session. A failed run ends the session with the same message as a failed startup run, so Kwame should test the script before removing the server policy.